A financial adviser looks after clients who hold a mix of funds and individual shares. He has noticed a credit-focused connector for Claude and wonders whether it is too narrow for him, since his questions range well beyond loans and bonds.

Morningstar's description of the Morningstar Credit Analytics connector speaks to this. Although the Claude marketplace listing is headed "Structured credit insights and analytics," Morningstar says that clients using the connector can explore cross-asset coverage, meaning coverage that spans more than one type of investment. The types it names are "funds, equities, and beyond." Morningstar adds that this coverage is enhanced by forward-looking insights from its global analyst teams. These are Morningstar's own claims about its product. On that description, both parts of the adviser's client holdings, funds and equities, are named as covered.